Install as app, Claude Desktop's beta feature for installing artifacts as desktop apps, excludes some artifacts at launch. Those made from a template, such as Docs, Slides, or Sheets, can't be installed. Legacy artifacts and live artifacts from Claude Cowork can't be installed either. Computer use is also limited on macOS: when Claude uses the computer, it can see an installed app but can't click or type in it.